**Seeing which files belong to a batch Scribe job**

An integration that needs the list of files for a particular batch Scribe job adds `/files` to the job's path in the Zoom AI Services API and sends a GET request:

```
GET /aiservices/scribe/jobs/{jobId}/files
```

The endpoint inventory kept by the partner-built Zoom plugin for Claude, found in Anthropic's knowledge-work-plugins repository, summarizes this call as "List Batch Job Files". Its operation ID is `listBatchJobFiles`.